AI assistants that use NetSuite AI Connector can be given guidance through a plug-in built for that purpose. The plug-in works with Claude and has its own entry among the plugins in Claude's marketplace, at claude.com/marketplace/plugins/netsuite-ai-companion. It goes by the name NetSuite AI Companion, which is distinct from the name of the connector whose use it guides.